**Cache misses after long Claude responses**

A follow-up request sent soon after a long Claude response finishes can still arrive too late to reuse the cached prompt. The clock began when the earlier request started, whether that request wrote the entry or read it. With the default 5-minute lifetime, a response that takes 4 minutes to generate leaves a window of 1 minute. For workloads where the next request may begin after expiry, Claude API prompt caching provides the 1-hour cache TTL.